A developer whose codebase is in a language other than Python, JavaScript, TypeScript or C finds that the migration tooling she downloaded cannot map her dependencies. She considers writing support and sending it upstream.

The Claude Code Migration Kit (GitHub repository anthropics/code-migration-kit-with-claude-code) is not accepting contributions. Its README describes it as reference code published as a companion to the blog post "How Anthropic runs large-scale code migrations with Claude Code." The repo is not actively maintained, and issues and PRs are not monitored.

The route open to her is a fork. The README says users are welcome to fork the kit and adapt the dependency mappers for their own ecosystem. The mappers live in `scripts/` and cover Python, JS/TS and C headers. The kit is licensed under Apache-2.0, with the terms in its `LICENSE` file.